Access to a customer-managed encryption key isn't always all or nothing across a Claude API organization. The key management service may turn away one workspace while serving its neighbor, for instance when an AWS key policy lists workspaces. So when an encryption key event arrives through organization webhooks (beta), every workspace on that key needs a separate trial. The trial is a Messages API request made in that workspace, using an API key that is able to act in it.